### No "Connect tokens" section on the tunnel's page

*We have a compromise on a Claude Enterprise MCP tunnel, but its page has no Connect tokens section at all. Am I looking at the wrong procedure?*

There's a procedure to run before it. A missing **Connect tokens** section is one of three signs that send you to the research preview tunnel response first. The other two are a **Beta** badge and a **Beta token** on the tunnel's page. Any one of the three is enough.

One exception keeps you from going in circles: if the research preview steps are what sent you to the compromise response, skip that detour and carry on with the compromise steps.